# How to rename an inline marketplace that Claude Code refuses

Use this procedure when a settings file declares a plugin marketplace inline with `"source": "settings"`, and Claude Code refuses its name for impersonating an official Anthropic marketplace. This can affect a marketplace that used to work. Claude Code tests the name on every read of the catalog, so one that was registered before the check blocked it stops loading together with its plugins.

Order matters. Removing a marketplace also deletes its entry from your settings files, so the rename has to come first. Claude Code v2.1.292 or later lists these steps in the error message.

1. **Rename the entry.** Open each settings file that lists the marketplace under `extraKnownMarketplaces`. Give the entry's key and its `source.name` the same new name, in plain ASCII, that doesn't look like an official one. If the marketplace comes from your organization's managed settings, the administrator does this step.
2. **Remove the old name.** Use the **Marketplaces** tab in `/plugin`, or run:

   ```bash
   claude plugin marketplace remove <old-name>
   ```

   The removal also uninstalls the marketplace's plugins and deletes their data, options and secrets where it can.
3. **Restart and reinstall.** Start Claude Code again, from the project's folder if you edited a project's settings file. Then install the plugins from the renamed marketplace.